**In TypeScript I'd normally model contact details as a record of string to string. Good fit for a Claude output schema?**

Not a good fit. A record type lists no keys for Claude to fill, and the same goes for map and dictionary types in other languages. For structured outputs on the Claude API, name every key of each object in the schema.

With the TypeScript SDK, spell the keys out in a Zod object:

```typescript
import { z } from "zod";
import { zodOutputFormat } from "@anthropic-ai/sdk/helpers/zod";

const ContactInfoSchema = z.object({
  name: z.string(),
  email: z.string(),
  plan_interest: z.string()
});

const format = zodOutputFormat(ContactInfoSchema);
```

Pass the result to `client.messages.parse()` as `output_config.format`. Claude then has three named fields to fill: `name`, `email` and `plan_interest`.